**Get Project Usage** is the beta Claude API endpoint `GET /v1/organizations/analytics/projects`. It reports activity metrics for each project on a given day, with rows sorted by project ID unless another sort is requested and results split into pages by cursor. Only organizations on a Claude Enterprise plan can call it, and the API key must carry the `read:analytics` scope.

```bash
curl https://api.anthropic.com/v1/organizations/analytics/projects \
    -H 'anthropic-version: 2026-10-21' \
    -H "Authorization: Bearer $ANTHROPIC_API_KEY"
```